Chen's onboarding workflow moves a business customer to the next step as soon as Anthropic accepts it into an enterprise program. The step concerns one particular option, and Chen has been checking only the overall acceptance.

On a Claude API user profile, the record of one customer, `programs.efs.status` is Anthropic's decision on the entity for Enterprise Frontier Safeguards. It is `pending` while the decision is awaited, `active` once the entity is approved, and `rejected` once Anthropic has declined or has removed the entity from the program. `active` does not mean that any one feature is approved, so the needed feature must be read in `programs.efs.features`:

```python
# profile: parsed JSON of a retrieved user profile
efs = profile["programs"]["efs"]
cmek = efs["features"].get("cmek") if efs else None
approved = cmek is not None and cmek["status"] == "active"
```

Here `cmek` is customer-managed encryption keys. Lists show `efs` as `null`, and beta headers `user-profiles-2026-09-04` and earlier omit `programs`.